# Decision Guide: Choosing a Spreadsheet or Model Component in Pitch Agent

Four components of Pitch Agent, a plugin on the Claude marketplace, deal with financial models and spreadsheets. The right one depends on the job, and the descriptions below follow the plugin's listing.

**A model template needs to be filled in.** Choose 3-statement-model. It completes, populates and fills out templates for three-statement financial models, meaning the Income Statement, the Balance Sheet and the Cash Flow Statement. Requests to fill out model templates are what it is meant for.

**Equity needs to be valued from projected cash flows.** Choose dcf-model. DCF means Discounted Cash Flow, and this component creates such models for equity valuation. It retrieves financial data from SEC filings and analyst reports, then builds cash flow projections with a WACC (weighted average cost of capital) calculation.

**A company needs to be measured against comparable companies.** Choose comps-analysis. It produces comparable company analyses, which the listing calls institutional-grade, in Excel/spreadsheet format. Operating metrics, valuation multiples and statistical benchmarking are part of the output, and public company valuation is a listed use.

**A spreadsheet already exists and may contain mistakes.** Choose audit-xls. It checks formula accuracy and looks for errors and common mistakes. The audit can cover a selected range, a single sheet or the entire model, and it includes financial-model integrity checks such as whether the balance sheet balances.

The first three components build or complete something, while audit-xls examines a spreadsheet.